**Q: My colleague is taking over a migration I started with the Code Modernization plugin. I assume she doesn't need my chat history to pick it up. Is that right?**

Yes. The Code Modernization plugin for Claude Code (`code-modernization` in Anthropic's `claude-plugins-official` marketplace) keeps its state in files, not in chat. Later commands read the brief, the intent recorded in `INTENT.md`, and `PREFLIGHT.md`; they do not read your conversation. A second person, or you in a fresh session, can therefore run the `status` command and continue from where the work stopped:

```
/code-modernization:modernize-status <name>
```

Here `<name>` is the short label you chose for the system. The command reports where the work stands and what comes next.